**Do I have to pre-screen candidate models myself when Anthropic's routing handles refusals?**

No. With `"fallbacks": "default"` in the server-side fallback beta (`server-side-fallback-2026-07-01`) on the Claude API, routing removes unsuitable models for you:

- A model you lack access to is dropped, and no error is raised.
- If the request uses async tools, models without async tools support are skipped.
- If an image is sent with `"oversized_image": "error"`, a model that would resize it is dropped.

Keep handling refusals, though. The original refusal stands when its category has no recommended model, or when removing inaccessible models leaves the category with none. If the model you requested has no fallback models at all, the request simply runs on that model alone.